An observability lead traces his organization's Claude API calls with OpenTelemetry. After one team moves its Claude Code work to self-hosted runners behind the company's own proxy, the traces show fewer model calls than the team says it makes.

The gap is a known limit of the self-hosted Agent Proxy, the public beta proxy that runs in an organization's network between Claude Code sessions in a self-hosted environment and the services they call. OpenTelemetry tracing for the Claude API can miss model calls from sessions behind it. For these sessions, he should use Claude Code monitoring.

Claude Code's `grpc` telemetry export fails through the proxy, so he sets `OTEL_EXPORTER_OTLP_PROTOCOL` to `http/protobuf`, points `OTEL_EXPORTER_OTLP_ENDPOINT` at the collector's HTTP endpoint, and allows `POST` to the collector's host and port in a Claude Tag bundle that applies to the sessions.